How much header handling is left to you when a Java, Ruby or other Anthropic SDK program, or the `ant` CLI, calls the Claude Platform Admin API for customer-owned storage? Less than with cURL. In this Enterprise Frontier Safeguards (beta) setup on Google Cloud Storage, a cURL user writes the version and the Bearer token into each request. SDK and CLI users skip both, because the client sends the credential and `anthropic-version`. One manual item remains, which is the `efs-2026-10-01` beta value on workspace requests that set `inference_data_privacy`.